# Worked example: a hook that blocks deletes, and its first test

A team runs Claude Code's self-hosted Agent Proxy and wants to stop `DELETE` requests to its Git server. A request hook, the executable `request` that the proxy runs before Anthropic's check, can do this:

```sh
#!/bin/sh
read -r method target _ || exit 1
host=${target#*://}
host=${host%%[:/]*}
case "$host" in
git.example.com) ;;
*[!0-9.]*) exit 0 ;;
esac
if [ "$method" = DELETE ]; then
  echo "deletes are blocked by our proxy rules" >&2
  exit 2
fi
exit 0
```

The script takes the method and host from the request line. A `DELETE` to `git.example.com` or to any IPv4 address exits 2, which blocks it. Everything else exits 0 and passes on.

Because the rule matches on method, it depends on one proxy setting. A server can route on a header such as `X-HTTP-Method-Override` or `X-Original-URL`, so `SELF_HOSTED_AGENT_PROXY_STRIP_HEADERS` must name `X-HTTP-Method*`, `X-Method-Override`, `X-Original-*`, and `X-Rewrite-URL`.

Once the hook is installed and read, and before the proxy starts with it, the team tests it as the proxy's account. They replace `<hooks folder>` with the folder they installed it in:

```sh
printf '%s\r\n' 'GET https://git.example.com:443/ HTTP/1.1' 'Host: git.example.com' '' | env -i PATH=/usr/local/bin:/usr/bin:/bin CLAUDE_AGENT_PROXY_REQUEST_ID=0 CLAUDE_AGENT_PROXY_BODY_TRUNCATED=0 <hooks folder>/request
```

Running `echo $?` immediately afterward shows the exit code, which is 0 for this `GET`. In general, a test succeeds when the hook exits 0, 2, or 3 well within its timeout. A hook that exits 3, which means it answers the request itself, must also have written a complete HTTP response.